`CLIJSONDecodeError` is a Python Agent SDK (`claude-agent-sdk`) exception, derived from the base class `ClaudeSDKError`, with two triggers: JSON parsing fails, or a single message from the Claude Code CLI is longer than `max_buffer_size`. Its `line` attribute holds the line that failed to parse, and `original_error` holds the original JSON decode exception.

```python
class CLIJSONDecodeError(ClaudeSDKError):
    def __init__(self, line: str, original_error: Exception):
        self.line = line
        self.original_error = original_error
```